A developer supporting a regulatory team wants one background agent to pass work to another, and she sketches a design in which helpers call their own helpers three layers deep. Two things in the Claude for Legal repository (anthropics/claude-for-legal) shape that plan.

First, subagent delegation through `callable_agents` is a Research Preview capability, according to the README, and it supports only a single delegation level. Her three-layer chain does not fit within it.

Second, the repository includes `scripts/orchestrate.py`, a reference event loop that routes `handoff_request` events between agents through the user's own orchestration layer. That is the pattern to study for passing work from one deployed agent to another. The README points to the per-agent READMEs for security tier and handoff guidance.